Archera, a cloud commitment platform with a connector for Claude, states that five capabilities are free forever: visibility, forecasting, planning, automation and native commitment management. It says that it charges a premium under two conditions only. The charge applies to Guaranteed Commitments (standard cloud commitments that Archera stands behind) that the customer chooses to buy, and it applies only while they are saving the customer money.